An open-source contributor has finished converting old recorded values to a new attribute shape and asks what else his pull request needs before it can be accepted.

The Anthropic Terraform provider's REVIEW.md lists evidence that a state migration has to carry. A checked-in test must run the migration on state as the base, the branch treated as released, writes it. The pull request must also show, by a test or by Terraform runs it describes, that such state reaches an empty plan once the configuration is updated, and that a destroy works.

One more item is written for users. The pull request says what is left for them to do, such as the edit to their configuration or a `moved` block, in words that can go in the release notes. A condition that is missing or not shown makes the change a break like any other.